A board game café wants an assistant that settles rules disputes by looking up a base rulebook and then any expansion that changes the rule. The developer can describe what is needed, a pause to consider each lookup, but has no term to search for.

The Claude Platform term is interleaved thinking. It means thinking that takes place between tool calls: once a tool has returned, a model such as Claude Opus 5.6 can reason about the result before it calls another tool or answers. When the feature is absent, the model thinks a single time, at the start of its turn.

Interleaved thinking is part of adaptive thinking. It is on by default in the Messages API and always on in Managed Agents. Claude Opus 4.5 and Claude Haiku 4.5 interleave only with the deprecated extended thinking and a beta.